**Why "don't ask again" is sometimes missing in Claude Code**

If Claude Code is unable to show the full contents of what a user is asked to approve, the "don't ask again" option is held back. This dates from release 2.1.235, which also made the text shown and the options offered always agree with the scope of the grant. Both were improvements to Claude Code's permission dialogs.